`previous_message_not_found` is the result cache diagnostics gives when the response named in `previous_message_id` came from a different organization or workspace. The Messages API feature, which compares a request with an earlier one to explain prompt cache misses, needs both to run in the same organization and workspace. The way to check depends on the platform. On the Claude API, compare the `anthropic-workspace-id` response header of the two responses. On Claude Models on Google Cloud (Anthropic managed), compare the workspace ID in the two request URLs.